Outsiders will be running Claude Fable 5, or models of a similar class, to hunt for vulnerabilities in software products, and a vendor serving large enterprises in regulated industries needs to be ready. Vladislav Tankov gave this reasoning in August 2026 when he told Anthropic what his company's security team was preparing for. The company also white-box tests its own products for flaws, one of its largest Claude Fable 5 uses, and he said the model supports the effort instead of blocking it. Tankov is CTO at JetBrains.